**Session state in a Workers MCP server**

Session state for an MCP (Model Context Protocol) server on Cloudflare Workers is handled by Cloudflare's `McpAgent` wrapper, with no direct involvement from the developer's code. Anthropic's `build-mcp-server` skill explains that the wrapper relies on Durable Objects for this purpose. That is why the template's configuration file, `wrangler.jsonc`, contains the binding `{ "class_name": "MyMCP", "name": "MCP_OBJECT" }`. The skill labels the surrounding `durable_objects` block as boilerplate.